At Sergei's company, model traffic is routed through a LiteLLM gateway. A developer asks to use Claude Code, and Sergei, the network administrator, wonders whether he will have to carve out an exception that bypasses the gateway.

Claude Code supports corporate proxy configurations, including proxies like LiteLLM, on one condition: the proxy must support the Anthropic API spec. Sergei confirms that his proxy meets this condition and then follows the proxy configuration instructions in the Claude Docs.

If Claude Code fails to connect after setup, the ports are worth checking. Common issues with Claude Code behind a proxy arise from port restrictions in restricted environments.